The `--address 127.0.0.1` flag makes a `kubectl` port-forward fail when another program already holds the local port. Use it when forwarding the self-hosted Claude Managed Agents server from Kubernetes to your machine (the names here are a new install's):

```bash
kubectl -n cma-server port-forward --address 127.0.0.1 svc/cma-server 8400:8400
```

If the command fails for that reason, free the port and run it again before doing anything else, since the other program could read the keys you send there. Address the server as `127.0.0.1` and avoid `localhost`.